**`read:org` on a classic PAT for the MCP Registry**

`read:org` is the scope a classic GitHub Personal Access Token (PAT) needs in order to publish to an organization namespace on the MCP Registry, which is in preview. It lets the registry read your organization role and confirm that you are an Owner. The `read:user` scope is not required. A bare classic token still authenticates, and it publishes to your personal namespace.